`Stop`, `StopFailure` and `Interrupt` are the three Claude Code hook events for the end of a turn, and each one corresponds to a different ending. `Stop` fires when Claude finishes responding. `StopFailure` fires when the turn ends because of an API error. `Interrupt` fires when an interrupt ends the main conversation's turn. Hooks are user-defined handlers that Claude Code executes automatically when such events fire.